Among Claude Fable 5.2, Mythos 5.1, Opus 5.6, Sonnet 5.6 and Haiku 5.5, exactly one has adaptive thinking listed without the words "always on". The same model has the lowest entry price of the group, from $0.10 / $0.50 per million input / output tokens. It pairs `medium` default effort and a June 2026 knowledge cutoff with 1M tokens of context and 128K of output. That model is Claude Haiku 5.5.